A quality engineer at a publishing firm is asked what has actually been tested about how Claude Code chooses between two kinds of project instruction file.

The answer is in `tests/register.test.ts` of the agents-md mod, Claude Code's built-in plugin for loading `AGENTS.md`. It covers the default mode, `claude-md-or-agents-md`, and checks three loading cases. A project with `AGENTS.md` alone gets it as a project instruction file, with one debug-log line naming it and nothing in the transcript. A project with a `CLAUDE.md` of its own is left to the engine without a walk, the search through ancestor directories for `AGENTS.md` files. A failed walk leaves the context as handed.

She can run these checks herself:

```
claude plugin test mods/agents-md
```